**Doesn't the `ant` CLI notice that a self-hosted Claude Managed Agents server is running on my machine and use it automatically?**

It doesn't. `ant` calls the hosted service unless two environment variables point it at your server: `ANTHROPIC_BASE_URL` and `ANTHROPIC_API_KEY`, with the latter set to the server API key rather than your Claude API key. In an ordinary terminal, exporting them once is enough. A shell that doesn't keep variables between commands needs both set again in each `ant` command. For the Docker Compose stack, from the directory that holds `.env`:

```bash
ANTHROPIC_BASE_URL=http://127.0.0.1:8400 \
ANTHROPIC_API_KEY=$(grep '^CMA_SERVER__API_KEY=' .env | cut -d= -f2) \
ant apply --yes quickstart-agent.md
```

Here `quickstart-agent.md` is the file that defines the agent to create.